**Questions and answers about Safety Correspondence**

These answers apply to Enterprise Frontier Safeguards (EFS), a beta offering from Anthropic, used with customer-owned storage: a bucket in your own cloud account.

*What counts as Safety Correspondence?*
Three things do: Safety Cases, Safety Notices, and your Safety Case Responses. It is one of three data categories that can go into your bucket, alongside Sealed Safety Data and Transcripts. Each category has its own readers, and the effect of a write failure depends on the category.

*Does it quote what users sent to Claude?*
No. Safety Correspondence never contains your prompts or responses.

*What does a Safety Case hold, then?*
It holds identifiers and descriptive details. Examples are the status, timestamps, policy categories, and any enforcement action taken. It also references the related Transcripts, which are the readable copies of prompts and responses.

*Who can read Safety Correspondence?*
Both your team and Anthropic can. In your bucket, Anthropic can read Safety Cases and your Safety Case Responses, using the review role if the bucket is on Amazon S3.

*Could Anthropic edit a response we stored, or open the referenced Transcript?*
Its identities can do neither. They can't write or change your Safety Case Responses, and they can't read your Transcripts.

*Is our bucket the only place this correspondence exists?*
No. Anthropic also keeps a record of Safety Correspondence, regardless of where your Safety Cases are delivered. Authorized Anthropic personnel can read that record, which contains no prompts or responses.